Staff at an insurance brokerage notice that their tasks in the Claude tab begin in **Manual**, and they ask their administrator, Farid, for a more automatic option. The brokerage runs Claude Desktop on third-party (3P), which routes inference through a provider the organization configures.

The option is **Auto** mode. A task in the Claude tab offers it when an administrator sets `autoModeEnabled` to `true`, and it needs a model that supports it.

Turning the setting on makes Auto available without moving everyone into it. A new task starts in whichever mode the user last picked on that device, and in **Manual** for a user who hasn't picked one. Farid should also tell staff that scheduled tasks are separate, because they have their own permission mode.